**I always thought `anthropic-version` was the header you can't skip and `anthropic-beta` was the optional one. Is that how it works when deleting an organization webhook endpoint in the Claude API?**

For this method it's the other way around. On `DELETE /v1/organizations/webhooks/{webhook_endpoint_id}`, `anthropic-version` is an optional string. The `anthropic-beta` header, typed as an array of AnthropicBeta values, has to include `webhooks-2026-10-07`, because organization webhook endpoints are in beta. Omit that value and the request returns `404`.

A request can send both headers, for example:

```bash
-H 'anthropic-version: 2026-10-21' \
-H 'anthropic-beta: webhooks-2026-10-07'
```

Only the second line is required of those two.